**Got `stop_reason: model_context_window_exceeded` and no error. What happened?**

Generation reached the limit of the model's context window and stopped there. The Claude API accepts a request even when input plus `max_tokens` is larger than the window, so the overflow shows up in `stop_reason` on the response instead of as a rejection up front.

With thinking, two things fill the window: the thinking produced by the current request, and earlier blocks that the model keeps, each counted at the length of the full thinking. Check `stop_reason` in your response handling. To see the problem coming, use token counting to measure the conversation before you send it. Thinking block clearing can change which earlier blocks stay in the context.